A program manager notices that her to-do items carry details her assistant's notes lack: a link here, a remark that a launch has finished, a sign-off between two colleagues, a date. She would like those details kept with the right person or project.

Anthropic's productivity plugin covers this in the "Capture Enrichment" step of its `update` skill, whose stated reason is that tasks often contain richer context than memory, the plugin's files about people and projects. The skill tells Claude to extract and update four things. Links from tasks are added to project or people files. Status changes such as "launch done" update the project's status and demote the item from `CLAUDE.md`. Relationships, as in "Todd's sign-off on Maya's proposal", are cross-referenced between people. Deadlines are added to project files. The step runs as part of `/productivity:update`.